The `/claim-chart` skill in Anthropic's litigation-legal plugin has a strict quotation rule for patent claim charts. Once Claude finds evidence for a claim element, whether from accused-product material or from prior art, the skill instructs it to quote that evidence verbatim: "Character-for-character. No paraphrase." Quotations are cut at sentence boundaries, and any elision (omitted text) is marked.